**I have an Analytics API key, and the thing is literally called the Claude Code *Analytics* API. Same key, surely?**

The names are similar, but there are two APIs with two key types. The Claude Code Analytics API belongs to the Admin API and needs Admin API credentials, such as a Console Admin API key or an access token with the `org:admin` scope. An Analytics API key goes with a different product, the Claude Enterprise Analytics API, which uses it instead of an Admin API key.

Which one you want depends on whose activity you're after. If yours is a Claude Enterprise organization and you want the Claude Code activity of claude.ai users, the Claude Enterprise Analytics API reports it, and your Analytics API key is the right key type.